**Why valid hook JSON can be ignored in Claude Code**

A hook is a user-defined shell command that Claude Code runs at a specific point in its lifecycle, and it can report a decision by printing JSON to stdout. Valid JSON is not enough on its own. When the decision has no effect and the transcript shows no error, there are two causes to check: other output reached stdout before the JSON, or a field sits at the wrong level.

The first cause comes from how Claude Code classifies output. Unless the hook is async, output that does not begin with `{` is read as plain text. The following stdout is therefore treated as text, and the block decision is ignored:

```text
Shell ready on arm64
{"decision": "block", "reason": "Not allowed"}
```

Since the hook exited 0, nothing in the transcript flags the problem. The stray first line usually comes from an unconditional `echo` in the shell profile. Hooks run in non-interactive shells, yet the profile can still be sourced: Git Bash does it, and so do some configurations, such as `BASH_ENV` pointing at `~/.bashrc`. Whatever the profile prints lands on stdout ahead of the hook's own output.

The second cause is structural. Both `permissionDecision` and `additionalContext` belong inside the `hookSpecificOutput` object. A hook that returns either one at the top level still produces JSON that parses, so there is no parse failure to report. Claude Code ignores the misplaced fields and raises no error.